Authenticating the client is only one use of the credential in the sample Python webhook handler for self-hosted Claude Managed Agents workers (beta). The call that claims work and the call that processes it are both handed the key again, along with the environment's ID:

```python
client = anthropic.AsyncAnthropic(auth_token=environment_key)

# passed to client.beta.environments.work.poller() and to handle_item():
#   environment_id=environment_id,
#   environment_key=environment_key,
```

One secret fills `auth_token` and both `environment_key` arguments, and it comes from `ANTHROPIC_ENVIRONMENT_KEY`. The ID comes from `ANTHROPIC_ENVIRONMENT_ID`.